# Decision guide: proposal codes in the openshell-policy demo

In the `openshell-policy/` demo of anthropics/claude-quickstarts, an agent in an NVIDIA OpenShell sandbox can propose a policy rule. The sandbox's policy has to prove inside the ceiling, a signed boundary. Every decision appears in `make status` and `state/ledger.jsonl`, and its code tells you whether to act.

**`outside_ceiling` during `make demo`: do nothing.** The demo approves and then promotes example.com, and it rejects api.github.com with this code on purpose. The rejection happens at most twice, since the breaker stops a session at three. A second session that needs no proposal and a shrink dry run follow.

**`gateway_draft`: do nothing.** OpenShell drafts a rule for each denied connection. These drafts are rejected without being read and add nothing toward the breaker.

**`proposals_disabled` on every proposal: check the profile.** The setting `profiles.<name>.proposals` in `agentpolicy.yaml` is off, which is the default for a profile that is not listed. The demo's `hello` profile is the only one with it on.

**`revoked`: leave the decision to the user.** The profile's `revoked.txt` lists that host and port because a person or `shrink` took it away. The proposal is escalated, and `promote` skips a grant that `is in revoked.txt`. Deleting the line gives the access back, and only the user should make that call.

**`unenforced_rule`, or `unproven` with `without enforced inspection`: reject with a reason.** The pending rule names a `protocol` without `enforcement: enforce`, or it sets `tls: skip` or `allowed_ips`. Use `openshell rule reject` and give a reason, so that the agent proposes the rule again with `enforcement: enforce`. Approving it unchanged leaves a sandbox that no longer proves inside the ceiling, and that sandbox gets no worker at the session's next work item.